`compaction` blocks under the Claude API beta `compact-2026-09-04` replace one another over the life of a conversation. For a second or later round of on-demand compaction, send a request that begins with the current block and includes the field below. Once the new block is returned, it is the only one to send. A request containing more than one `compaction` block fails with a 400.

```json
"compaction": {"type": "summarize"}
```